# How to prepare a growing tool catalog for Claude's tool search tool

Tool search, used through the Messages API, lets Claude find tools on demand so that all definitions needn't be loaded up front. These steps suit a team whose catalog is expanding.

1. **Confirm that the catalog qualifies.** One condition is enough: 10 or more tools, definitions above 10k tokens, selection accuracy that falls as tools are added, multiple aggregated MCP servers (200+ tools), or a library that grows over time.

2. **Split the tools.** Leave the 3–5 that are used most often non-deferred. Mark the others `defer_loading: true`, which keeps them out of context until a search finds them. The ceiling is 10,000 such tools per request.

3. **Name by group.** A consistent service or resource prefix, such as `slack_` or `github_`, lets a single search reach a whole family of tools.

4. **Describe tools in users' words.** Names and descriptions should be clear, and descriptions should contain the keywords people use for their tasks.

5. **Tell Claude what it can look for.** Add a system prompt section on tool categories. A sample sentence is "You can search for tools to interact with Slack, GitHub, and Jira."

6. **Watch and refine.** Monitor which tools Claude discovers, then adjust descriptions. In a streamed response the searches are visible too. Each call begins with a `content_block_start` event holding a `server_tool_use` block, for example with `"id": "srvtoolu_xyz789"` and `"name": "tool_search_tool_regex"`. The `content_block_delta` events of type `input_json_delta` come next, and their `partial_json` carries the pattern, such as `{"pattern":"weather"}`.